Cody, the AI coding assistant that Sourcegraph introduced in 2023, allowed developers to select Claude as the large language model powering its features from its initial release. In 2024 Sourcegraph made the entire Claude 3 model family accessible to developers on every Cody plan. That family consisted of three models: Haiku, Sonnet and Opus.